Data in a Claude Managed Agents session can live in more than one place. Storage at rest and endpoint processing fall under the Console-configured workspace geo, which Managed Agents honors. A team that wants the agent's tools to run, and its sandbox files to stay, on its own machines uses a self-hosted sandbox. That choice does not move memory stores: a copy of an attached store's contents goes to the sandbox for the session, while Anthropic remains the one storing them.